A contract-drafting tool lets its administrators pick a Claude model from a dropdown, and the developer wants a badge beside each model that can receive prioritized handling. She needs an exact list of IDs instead of a guess.

That handling comes from service tiers, which are available on select models. On the Claude API they have stable status for these seven:

- `claude-fable-5`
- `claude-opus-4-8`
- `claude-opus-4-7`
- `claude-opus-4-6`
- `claude-opus-4-5-20251101`
- `claude-sonnet-4-6`
- `claude-haiku-4-5-20251001`

A model's place on the list does not grant priority by itself. Service tiers are legacy, and Priority Tier on the Messages API needs a capacity commitment, which covers a specific model version and is no longer sold. The badge should therefore appear only for a model that the organization's existing commitment covers. Service tiers are not available in Managed Agents.